The technical lead of a small game studio is drawing up a list of what the team's online service needs: a database, player sign-in, live updates and somewhere to keep uploaded files. The team runs on Neon, and he wants to know how much of that backend one Claude plugin reaches.

The Neon plugin in the Claude plugin marketplace answers with a list. According to its marketplace listing, the plugin covers seven Neon backend services:

- Lakebase Postgres
- Managed Better Auth
- Realtime
- Object Storage
- Functions
- the Data API
- AI Gateway

The listing says that these are managed with the Neon agent skills and the Neon MCP Server. He can set his own list beside these seven names and check which of the studio's Neon services appear before he installs the plugin.